**Asked chattily:** So my session hit `retries_exhausted` and it's just parked there. No new turn, no activity. My workflow runs did a lot of work and I'd hate to lose track of it. Where do I even look?

**Answer:** Look backward on the event stream. When a Claude Managed Agents (beta) session stays idle after `retries_exhausted`, the `session.error` event that preceded the idle tells you why the agent's turn failed. Fix that cause first, for example a billing failure.

Then you have two options. You can send a `user.message`, or you can read the `result` of each workflow run yourself. That field arrives on the run's `workflow_run.status_ended` event, for example as `{"type": "completed"}`. A run might still be running when this idle comes, in which case its ending event hasn't arrived yet.